Combining a list of trusted sites with a list of banned sites on one Claude web search tool definition earns a 400 error from the API. Pick a single approach: `allowed_domains` to include results only from certain domains, or `blocked_domains` to keep certain domains out. Either way, omit the scheme such as `https://` and write the bare domain, adding a path like `example.com/blog` if needed.

```json
{
  "type": "web_search_20250305",
  "name": "web_search",
  "blocked_domains": ["untrustedsource.com", "example.com/blog"]
}
```